Code that reads or writes Model Context Protocol (MCP) traffic needs one type that covers every valid JSON-RPC object, whether the object has just been decoded from the wire or is about to be encoded for sending. Such an object takes one of three forms: a `JSONRPCRequest`, a `JSONRPCNotification`, or a `JSONRPCResponse`. The 2026-07-28 version of the MCP schema joins these three in a union and names it `JSONRPCMessage`.

```typescript
// MCP 2026-07-28: any valid JSON-RPC object, incoming or outgoing
type JSONRPCMessage = JSONRPCRequest | JSONRPCNotification | JSONRPCResponse;
```